**WezTerm support and model name checking in Claude Code**

Two consecutive Claude Code versions shipped on September 10, 2025, each updating a slash command. A model name supplied by the user was validated from version 1.0.111 on, and the command doing that check was `/model`. People using the WezTerm terminal were covered by version 1.0.110, which added WezTerm support to `/terminal-setup`.